When an MCP connection or an approved read fails, the things to examine include sanitized HTTP/JSON-RPC evidence, the protocol version, scopes, timeout, quota and bounded retry design. A skill that uses these inputs to diagnose the failure comes with MCP Connections - Automations.app, the Claude marketplace plugin made by Automations.app. That skill is `mcp-error-and-rate-limit-triage`.